A patent counsel stopped partway through setup last week and wonders whether he must start from the beginning. The cold-start-interview skill of the ip-legal plugin, in Anthropic's anthropics/claude-for-legal repository, tells Claude to read the practice profile at `~/.claude/plugins/config/claude-for-legal/ip-legal/CLAUDE.md` and act on its state.

If the file does not exist, Claude starts the interview. If it contains this pause comment, Claude greets him and offers to resume from that section:

```
<!-- SETUP PAUSED AT: -->
```

When the file has `[PLACEHOLDER]` or `[Your Company Name]` markers but no pause comment, the template was never completed, so Claude offers to start fresh or resume wherever the placeholders begin. A populated file, with no placeholders and no pause comment, means the plugin is already configured, and the interview is skipped unless `--redo` is passed.